A teaching assistant preparing a coding lab can list her Claude Code plugins without trouble, but every attempt to add, remove or refresh one is turned down. She noticed a small note in the listing and assumed it was unrelated.

It is the same problem in two forms. When `installed_plugins.json`, Claude Code's record of installed plugins, contains a record the running version cannot read, `claude plugin list` prints `installed_plugins.json holds a record under "<id>" that this version of Claude Code cannot read` as a `Note:`. The commands that change things refuse, each with its own prefix before that same text:

* `claude plugin install`: `Plugin "<name>" was not installed:`
* `claude plugin uninstall`: `Plugin "<name>" was not uninstalled:`
* `claude plugin update`: `Plugin "<name>" was not updated:`

She should begin by updating Claude Code with `claude update`.